**When someone clicks an old conversation in my app, I assumed I had to start the agent again with `query()` just to display the history. That seems heavy. Is it really required?**

No. The Claude Agent SDK saves every conversation as a JSONL transcript on disk, and `get_session_messages()` reads that file back. It rebuilds the message chain from the transcript and returns the user and assistant turns in order, which is what you load into the main view after a click. Because it is a pure file read, the agent doesn't need to be running.

```python
from claude_agent_sdk import get_session_messages

messages = get_session_messages(session_id, directory=DEMO_DIR)
```

Set `directory` to the project directory the session ran in (`DEMO_DIR` above). The function is available in the Python package `claude-agent-sdk` from v0.1.51.